A `BetaClaudeTagBundleRepositories` value is what Anthropic's Rust SDK gives back when a program fetches or modifies the repositories of a Claude Tag bundle. The endpoint is `/v1/organizations/claude_tag/bundles/{bundle_id}/repositories`, addressed by bundle ID alone with no per-repository segment. Fetching uses `GET` through `retrieve(RepositoryRetrieveParams)`, while modifying uses `POST` through `update(RepositoryUpdateParams)`. Those are the only two methods on the beta sub-resource `client.beta().organization().claude_tag().bundles().repositories()`.

```rust
// params is a RepositoryRetrieveParams
client.beta().organization().claude_tag().bundles().repositories().retrieve(params).await
```